**Q: If I copy my Dispatch chats into a project, can Claude actually read them? And will a really long history survive whole?**

Claude can read them, but a very long history may be trimmed. With "Copy to project" in Claude Desktop (Pro, Max, and Ultra plans), the chat history from Dispatch, the retired Claude Cowork beta feature, is added to the project's Library as a file Claude can read. That lets you pick up where you stopped. Very long chats keep the newest messages, up to 20 MiB when you copy to a project. The "Download files" option has a higher limit of 64 MiB, again keeping the newest messages, so downloading as well preserves more of a very long chat.